`CreateAccountTelemetryDestination` authorizes `POST /v1/organizations/telemetry_destinations` on Claude Platform on AWS, creating a destination for exported telemetry. Related `aws-external-anthropic` IAM actions cover other methods and paths under that same base route:

| Action | Method and path |
| --- | --- |
| `ListAccountTelemetryDestinations` | `GET` on the base route |
| `GetAccountTelemetryDestination` | `GET /{id}` |
| `UpdateAccountTelemetryDestination` | `POST /{id}` |
| `DeleteAccountTelemetryDestination` | `DELETE /{id}` |
| `TestAccountTelemetryDestination` | `POST /{id}/test` |

These six are account-scoped, so use `Resource: "*"`. CloudTrail classifies them as Management events.